**Rust, Claude Platform on AWS: which crate, which constructor?**

The crate is `anthropic`, with its `aws` feature turned on. That feature enables Claude Platform on AWS, the service that Anthropic operates with AWS IAM access control and AWS Marketplace billing:

```bash
cargo add anthropic --features aws
```

Create the client from the environment:

```rust
let client = anthropic::platforms::aws::Client::from_env()?;
```

Set two variables beforehand: `AWS_REGION` for the AWS region and `ANTHROPIC_AWS_WORKSPACE_ID` for the Claude workspace that your requests are routed to. Both are required, and there is no fallback for either. Once built, the Rust client is used like the regular Anthropic client and takes bare model IDs such as `claude-sonnet-5-6`, with no `anthropic.` prefix.